To read a Claude-written routine on an iPhone while exercising, the user needs Apple Notes to be syncing over iCloud. Claude writes the note on a Mac, in the Notes app on that computer, and iCloud sync is what makes it show up on the phone too. The piece that does the writing is the "Read and Write Apple Notes" desktop extension, which runs in the Claude desktop app.